**`ToolResultContent.structuredContent` (MCP)**

`structuredContent` is an optional field, typed `unknown`, on the Model Context Protocol (MCP) `ToolResultContent` interface, which carries a tool's result back to the assistant in sampling. It can hold any JSON value: an object, array, string, number, boolean or null. If the tool defined a `Tool.outputSchema`, the value SHOULD conform to that schema. `ToolResultContent` is deprecated as of protocol version 2026-07-28 (SEP-2577) and remains in the specification for at least twelve months.